Before pitching a new footwear client, an agency strategist wants to know what a rival company is running right now and which of its ads reach the most people. Spy Brands, a feature of the QuickDesign CLI (`@quickdesign/cli`), queries a competitor ad library for this kind of research. It covers per-brand ads, cross-brand winners and this-week trends.

He begins by searching for the rival by name, adding `--human` for pretty-printed output in place of raw JSON. He then asks for that brand's active ads, sorted by impressions and limited to five:

```bash
quickdesign spy brands --search "Kizik" --human
quickdesign spy brand-ads <brand-id> --status active --sort most_impressions --limit 5
```

"Kizik" is the example name in QuickDesign's README, and `<brand-id>` stands for the identifier of the brand whose ads he wants to see.